Premium-billed parameters and billed refusals are two Claude API costs that token counts do not reveal. The first comes from requests that set `speed`, `inference_geo`, or another parameter charged above the standard rate. The second comes from responses ending in `stop_reason: "refusal"`, some of which are billed. When an application's spend is profiled by reading its request-building code, both get an explicit check: search for the premium parameters, and size refusals as their own line item if they are a meaningful share of responses.